Before sending Claude API requests from Rust, look at what kind of credential the program uses. Several authentication options exist, Workload Identity Federation among them. One case needs an extra piece of information on the request: a personal key or a service account key whose scope is the organization. With such a key, the request states the workspace ID, and the beta Anthropic Rust SDK offers a per-request option to select the workspace. The request header that carries the ID is `anthropic-workspace-id`.